The restock skill in Anthropic's Small Business plugin describes the connectors it names as "the tested paths, not a wall." If the owner wants the flow to use a tool that isn't connected or listed, Claude is told to offer `build-connector`. That skill checks the connector directory first and connects through Zapier otherwise, never hand-building against a raw API. Once the connection exists, the tool joins restock like any other optional connector, under the same approval gates.